The review checklist in `journal-entry-prep`, a skill in Anthropic's Finance & Accounting plugin, tells a reviewer what to verify before approving a journal entry. Its first four items ask whether debits equal credits so that the entry is balanced, whether the accounting period is correct and not a closed one, whether the account codes exist and are appropriate for the transaction, and whether the amounts are mathematically accurate and supported by calculations.